A financial analyst wants to know whether the conversations she has in her spreadsheets are kept anywhere after she closes Excel, and what they would reveal. With Claude for M365, they are kept on her own device, in the browser storage of the Office webview, in an IndexedDB database named `claude-chat-history`. It holds conversation transcripts with their titles and timestamps, and it is scoped to one user, one organization, and one Office app.

A transcript contains more than what she typed. It includes the document, email, and calendar content that Claude read. Every saved conversation also records the name, type, and size of each attached file. In Excel, Word, and PowerPoint, the conversation keeps the document's file path or URL as well.